A payments company with a Claude Enterprise organization has internal tools in Python, Go and PHP, and each team has hand-rolled its own HTTP wrapper for managing plugins. A staff engineer wants to retire the wrappers.

Anthropic's SDK already exposes the Plugins API. The endpoints sit under `client.organization`, spelled `client.Organization` in C# and Go, `client.organization()` in Java and Rust, and `$client->organization` in PHP. For shell work, the `ant` CLI has them under `ant organization`. Both the SDK and the CLI send the `anthropic-version` header automatically.

In Python, with an Enterprise Admin API key in the `ANTHROPIC_API_KEY` environment variable:

```python
client = anthropic.Anthropic()

plugins = client.organization.plugins.list(owner_type="organization", limit=20)
for plugin in plugins:
    print(f"{plugin.id}: {plugin.name}")
```

The Go team starts from `client.Organization` and the PHP team from `$client->organization`.